The ticket-deflector skill's refund-denial example, part of Anthropic's Small Business plugin, warns Claude against drafting a refund merely because the customer is loyal and her email is angry. Its fictional customer has eleven prior orders, and the example says: "Eleven orders is a reason to handle her carefully, not a reason to invent an exception the owner never wrote." If an exception is to be made, the business owner makes it, after reading the draft.